**Q: Getting a 400 with `model is required` from our Claude apps gateway. A teammate saw `model must be a string`. What's the difference?**

Both messages mean that the request's `model` value is malformed, and in both cases the request fails at the Claude apps gateway with a `400` status.

* `model is required` appears when the value is missing or empty. This message requires gateway v2.1.228 or later.
* `model must be a string` appears when the value is some type other than a string. This message requires gateway v2.1.221 or later.

In your case, check that the request includes `model` and that it isn't empty. Your teammate's request is sending a non-string value and needs to send the model as a string.